Tapbacks, message edits and threading in iMessage depend on Apple's private API, which puts them beyond what AppleScript can do. Because Anthropic's iMessage plugin for Claude Code relies on AppleScript for outbound messages, it can send but offers none of those features. The alternative named in the plugin's README is BlueBubbles, with the caveat that using it requires disabling SIP.